Coaches using a swim-club app want lap times delivered as an Excel workbook, and the developer would rather not write or upload any packaging of their own.

Anthropic's pre-built Agent Skills cover this. Skills are folders of instructions, scripts, and resources that run through the code execution tool in the Messages API. A pre-built one goes into `container.skills` with `type` set to `anthropic` and a short name as `skill_id`: `pptx`, `xlsx`, `docx`, or `pdf`. The optional `version` is date-based, such as `20251013`, or `latest`. With the Python SDK:

```python
client = anthropic.Anthropic()

response = client.messages.create(
    model="claude-opus-5-6",
    max_tokens=4096,
    container={
        "skills": [{"type": "anthropic", "skill_id": "xlsx", "version": "latest"}]
    },
    messages=[
        {"role": "user", "content": "Create a lap-time tracking workbook for a swim club"}
    ],
    tools=[{"type": "code_execution_20250825", "name": "code_execution"}],
)
```